# Earnings Night with a Scheduled Agent: A Sequence

This timeline follows the overnight earnings workflow that Anthropic describes in its guide "The AI investment firm." It rests on three abilities the guide attributes to Claude in front-office work: running scheduled tasks overnight, pulling needed data through connectors (links to the systems that hold it), and updating models.

**Overnight, step 1: reading.** A scheduled agent reads the earnings release, the transcript and the filings, reaching them through connectors.

**Overnight, step 2: comparing.** The agent sets the reported results against two benchmarks, consensus and the team's own model.

**Overnight, step 3: updating.** It then updates the team's model.

**Overnight, step 4: drafting.** Finally, the agent writes a first-take note, an initial reaction to the results.

**Morning, before the market opens.** The analyst begins the day with a marked-up model and a note to review and edit.

For teams setting up these overnight steps, the guide names Anthropic's financial services plugins as a starting point.

**On request, in Excel.** Model work is not limited to the scheduled run. An analyst can ask Claude to roll a coverage model forward from the 10-Q, a company's quarterly filing. Other requests the guide mentions are adding a sensitivity tab and turning a broker's hard-coded sheet into live formulas. Claude makes its edits in the workbook itself and cites the cells behind each answer.

The same update-and-draft pattern applies after other company events, not only earnings releases. Anthropic's stated outcome for front-office research and diligence is that analysts and deal teams can cover more names and deals.